For a look at the logs and performance metrics of Render infrastructure, an AI app or agent has three tools to call: `list_logs` and `list_log_label_values` on the log side, and `get_metrics` for metrics. Streaming logs and analyzing those metrics through natural language are capabilities of Render's official MCP server, the connector that appears under the name Render in the Claude marketplace.